Every evening, a freight brokerage runs a PHP script that logs what each of its agent conversations has attached, one ID per line. The script handles most entries but trips on a few that have no ID to print.

Those entries are memory stores. In Claude Managed Agents (beta, through `$client->beta` in the Claude PHP SDK), `sessions->resources->list()` takes a session ID and returns that session's resources in its `->data` array. Each entry has a `type`, but an entry whose type is `memory_store` has no `id`. Checking the type before reading the ID fixes the script:

```php
$listed = $client->beta->sessions->resources->list($session->id);
foreach ($listed->data as $entry) {
    if ($entry->type === 'memory_store') continue; // has no id
    echo "{$entry->id} {$entry->type}\n";
}
```

Any loop that reads `$entry->id` from this list needs the same check.